The "Model deprecations" page on Claude Platform covers every Claude model and records two things about each: its lifecycle status and its retirement commitments. Claude Sonnet 5 illustrates both kinds of information, since its status is Active (legacy) and its retirement is set for not sooner than June 30, 2027. That date is an earliest possible point for retirement rather than a fixed shutdown day. The page is published at https://platform.claude.com/docs/en/about-claude/model-deprecations.